Qualified legal professionals should check a vendor agreement status report against the original documents. That requirement is written into vendor-check, the skill in Anthropic's Legal Productivity Plugin that produces such reports. The same notice describes the skill's role as assistance with legal workflows and states that it does not supply legal advice.